**Keep your results before removing a recurring Claude task**

Months of weekly reports can disappear along with the task that produced them. The sessions a Claude scheduled task started may be removed when the task itself is deleted, a behavior that was reported in a changelog entry dated November 17. The safe order is to save the briefings, summaries, or research you still want, and only then delete the task. Deletion happens on the **Scheduled** page, opened from the left sidebar or under **Explore** on a paid Claude plan.